# How to connect Claude Desktop on 3P to Microsoft Foundry with an API key

The API-key approach uses one shared, long-lived key and suits a proof of concept or a single team. It requires no per-device preparation: the Foundry resource's API key travels in the managed configuration as `inferenceFoundryApiKey`. Have the resource name, the key and a model deployment name ready.

1. On an evaluation device, open the in-app configuration window with **Developer > Configure Third-Party Inference…**.
2. Find **Inference provider** in the **Connection** section and set it to **Foundry**.
3. In the **Foundry credentials** card, set **Credential kind** to **Static API key**. The other approaches use **Interactive sign-in** (in-app Entra ID sign-in) or **Helper script** (a credential helper, an executable that prints the credential to stdout at runtime).
4. Enter the **Azure AI Foundry resource name**, for example `your-foundry-resource`, and put the resource key in **Azure AI Foundry API key**. The Entra ID tenant ID, client ID and sign-in flow fields are hidden for this credential kind.
5. Fill in **Azure AI Foundry base URL** only if requests should go through a gateway. The field is optional.
6. Under **Models**, add one or more **Model list** entries. Each entry uses the Microsoft Foundry deployment name.
7. Click **Export**. You get a `.mobileconfig` file for macOS or a `.reg` file for Windows.
8. Deploy that file with your MDM (mobile device management) tool.

Expressed as configuration keys, a Foundry setup has three parts: `inferenceProvider` set to `foundry`, the resource name in `inferenceFoundryResource`, and exactly one credential source. In this procedure the API key is that single source, so do not add Entra ID sign-in or a credential helper alongside it.